`TaskUsage` is a TypedDict in the Python Agent SDK that holds token and timing data for a background task, meaning work tracked outside the main turn, such as a subagent or a backgrounded Bash command. It declares three keys, all integers: `total_tokens`, `tool_uses` and `duration_ms`. It is the type of the `usage` field on `TaskProgressMessage`.

```python
class TaskUsage(TypedDict):
    total_tokens: int
    tool_uses: int
    duration_ms: int
```